A junior attorney at a logistics provider is preparing a demand against a company that turns out to be one of his employer's customers. He assumes that going through the pre-drafting questions also cleared any conflict of interest.

It did not. The `demand-intake` skill in the litigation-legal plugin of Anthropic's claude-for-legal repository does not run the conflicts check. That check lives in the matter-intake workflow or outside this skill.

What the skill does provide is a warning. If the counterparty is a customer or a known entity, it tells Claude to flag that the demand should clear conflicts before sending, per the plugin's configuration file:

```
~/.claude/plugins/config/claude-for-legal/litigation-legal/CLAUDE.md
```

Because his recipient is a customer, the condition applies. The attorney should treat the flag as an open task and get conflicts cleared elsewhere before the letter goes out.